**Accounting for a run after it has finished**

A completed workflow run (one execution of a program the agent wrote) in Claude Managed Agents (beta) can still be measured, because the session's thread list keeps archived threads, shown as `terminated`. Fetch every page of that list, feeding `next_page` into `page` and stopping when the value is `null` or absent. Keep only threads whose `workflow_run_id` matches the run. Adding their `list_cost` values would miss session runtime and combine individually rounded figures. The token total comes from adding the counts in each thread's `usage`, ignoring any thread that lacks the field.